Dmitri is building the attendee list for a virtual wine-tasting site. Names should appear as guests arrive, vanish when they go, and refresh when someone mutes or renames themselves. His first attempt printed `undefined` because he treated each notification as one person.

The Zoom Video SDK for Web reports these changes through three events. `user-added` fires when a participant joins, `user-removed` when one leaves, and `user-updated` when a name, mute status, video status or similar detail changes. Each payload is an array of participants, so a handler has to loop over it. The Zoom plugin's event-handling guide does so like this:

```javascript
client.on('user-added', (payload) => {
  // payload is array of participants
  payload.forEach(user => {
    console.log('Joined:', user.displayName, 'ID:', user.userId);
    createParticipantUI(user);
  });
});
```

Dmitri uses the same `payload.forEach(user => ...)` loop for the other two events, reading fields such as `user.userId` and `user.displayName` from each entry.